**Q: When an investigator isn't sure the treatment caused an adverse event, what does the clinical-trial-protocol skill say to record?**

Under Anthropic's clinical-trial-protocol skill, an uncertain investigator uses "Possible" or "Probable." These are two points on the 5-point attribution scale in protocol Section 8.3.3.2, which rates an event's relationship to the study intervention: Not Related, Unlikely, Possible, Probable and Definite. The investigator assesses each adverse event and documents the rationale. For reporting, Possible, Probable and Definite count as related, while Not Related and Unlikely count as unrelated, so an uncertain case is reported as related. Serious adverse events that are unexpected and related require expedited FDA reporting.